Priya leads a team porting a large service to a new language with many agents working in batches. Her laptop dies halfway through the night, and she wonders how a restarted run could know which files are finished.

The Claude Code Migration Kit, Anthropic's starter kit for large-scale language migrations with Claude Code (repository anthropics/code-migration-kit-with-claude-code), addresses this in its rulebook template, `templates/RULEBOOK.md`. Section 4, "Naming and output paths," says done-ness is detected by output files existing on disk. A translated file that is present counts as finished work. For that reason the naming and path rules are what make the whole run resumable, and the template says of them: "They are not style preferences." Priya fills them in as mechanical requirements of the run.